**Q: Our commerce agent passes every eval on every configuration, yet it still misbehaves in long sessions. What are we missing?**

One likely cause is the injected state, the conversation history a test case starts from. Anthropic's September 2, 2026 guide to effective commerce agents says most teams fail to test it properly. A case should encode the preconditions of a failure, not just the task. Some behaviors only emerge after a busy first turn with several tool calls, or after a contradiction earlier in the session. For those, a case starting from a clean state passes on every config and provides no meaningful data. The history that triggers the problem has to be built into the case.